**Do console settings decide who can use the gateway?**

A platform engineer at an insurance company, Tomás, plans to stop reviewing access on the company's gateway. His reasoning is that the Office add-in is now configured centrally, so the central settings will keep everyone in line.

That plan misreads how Claude for Microsoft 365 works when it's managed from the Enterprise Admin Console. A member signs in from the add-in with their Claude account, and the add-in then gets its connection and its settings from the console. Prompts still go to the organization's gateway or cloud provider. The console settings apply only to members who sign in to that organization, and members can change the connection. Tomás should therefore keep controlling access at the gateway or provider.